Practicing the Custom Connector setup in Claude requires the URL of a remote MCP server, meaning a Model Context Protocol server hosted on the internet. A ready-made address exists for following along: `https://example-server.modelcontextprotocol.io/mcp`. Copy it into the URL dialog that appears after choosing "Add custom connector" in the Connectors settings, then click "Add". This address belongs to MCP's Example Remote Server.